**Automating a recap that is due every week**

When an ad performance recap is due the same morning each week, Claude Cowork can pull fresh data, refresh the shared artifact, rebuild the deck and post the digest automatically. One setup runs the Marketing plugin's `/performance-report` skill against the connected ad platforms every Monday at 8am, saves the deck to the performance folder, and sends the top-three digest to `#paid-media`. Such a scheduled task is created either from Scheduled in the Cowork sidebar or by entering `/schedule` in the prompt.